The Claude's access table appears on every Claude Tag scope page (the Slack root, a workspace or a channel). It lists each connection, plugin, skill, repository and bundle that reaches the scope, with connections shown as connectors. A bundle is a set of connections, repositories, domains and plugins bound to scopes. The Inheritance column says where each item comes from. The listed connections belong to Claude Tag itself and are not anyone's personal connectors. `Add` gives the scope a single item without a bundle.